**My hand-written stream reader waits for `data: [DONE]` from the Claude API and never sees it. Is the stream broken?**

The stream isn't at fault. Claude API version `2023-06-01` removed the `data: [DONE]` event as unnecessary, so a reader shouldn't depend on it.

That version also changed how server-sent events (SSE) arrive. All events became named events, which carry an event name, in place of data-only events, which carry data without one. Your reader should handle events by their names.

While you're updating legacy code, look for checks on `exception` and `truncated` too. Version `2023-06-01` removed both of those legacy values from responses.